Before a change to a plugin catalog gets merged, Hana wants an automated check that confirms the catalog and the edited plugins are valid, and she would rather not hand that check write access or an API key. The `validate-plugins` composite action in `.github/actions` of anthropics/claude-plugins-community fits that description.

Among the repository's three plugin marketplace CI actions, `validate-plugins` is the gate. It checks a set of invariants numbered I1–I11, and it runs this command on the marketplace and on changed plugins:

```bash
claude plugin validate
```

The only permission it needs is `contents: read`, and it uses no secret, so Hana has nothing to add to her secrets. If she consumes it, she must pin `uses:` to a commit SHA. The repository is deprecated and will be archived and then deleted.